**Are matter workspaces switched on out of the box in Anthropic's litigation-legal plugin? If not, how do I get them?**

They are off by default. Matter workspaces, which keep each client's or engagement's context separate, are meant for multi-client practices, and in-house users of the litigation-legal plugin run at practice level only. There are two ways to enable them. Users in private practice have them turned on during cold-start, the plugin's setup interview. Alternatively, you can edit the `## Matter workspaces` section of the practice-level CLAUDE.md at `~/.claude/plugins/config/claude-for-legal/litigation-legal/CLAUDE.md`. While `Enabled` there reads `✗`, the workspace logic does not run.